**Past submissions in the grant-rfp-writer skill**

The grant-rfp-writer skill in Anthropic's Small Business plugin treats past applications and proposals, won and lost alike, as "the single most valuable input to every future draft." It tells Claude to gather them from Drive, M365 or uploads. A condition applies to the gathering: the store must be confirmed as the organization's own and searched by the organization's name, as set out in the plugin's `shared/tenant-scope.md` file.